Whether an entry that isn't a regular file or folder stops a Claude plugin directory submission depends on whether the plugin loads it. If the plugin does, the developer portal's validation blocks the submission until real files and folders are committed in its place. If the plugin doesn't, the report shows only a warning and submission can go ahead. Three kinds of entry fall under this check: symbolic links, Git submodules, and Git LFS pointer files.